**Q: How do I get at Zoom audio, video and transcripts live, rather than downloading a recording afterward? Which skills in the Zoom plugin handle that?**

Look at Real-Time Media Streams, one of the use cases in the `zoom-general` skill of the partner-built Zoom plugin in Anthropic's knowledge-work-plugins repository. It accesses live audio, video and transcripts via WebSocket, and it needs two skills: `zoom-rtms` and `zoom-webhooks`. Its linked file is `use-cases/real-time-media-streams.md`. Downloading recordings and getting transcripts is a separate use case, Recording & Transcription, which pairs `zoom-webhooks` with `zoom-rest-api` instead.